**YAML frontmatter and the filesystem model in Agent Skills**

YAML frontmatter is the metadata block of an Agent Skill's `SKILL.md` file. Its `name` and `description` are the only parts of each Skill placed in Claude's system prompt at startup. The rest, including the body of `SKILL.md` and every bundled file, stays on a filesystem until a task calls for it, and Claude then opens it with bash Read tools. Progressive disclosure, where Claude loads exactly what each task requires, depends on this filesystem model.